**Managed hooks ignore a person's plugin's environment writes**

A variable that a person's plugin set or deleted with `$.env.set` reads as it did before, absent if it was absent, for hooks an organization defines in Claude Code: managed-settings hooks, hooks of plugins managed settings install, and the managed status line and file suggestion commands. The `CLAUDE_CODE_SHELL_PREFIX` wrapper, a managed HTTP hook's header variables and the time given to hooks at session end are read the same way. Writes by an organization's plugin, and values from a later settings reload, do get through. The `sec-default` README documents this exception.